While writing a decommissioning runbook for a dental lab's order-tracking agent, a developer wants one exact address to paste in, so that whoever shuts down the route into the lab's private network doesn't have to hunt through menus.

That route is an MCP tunnel, the Claude Platform feature (in research preview) that carries traffic to MCP servers in a private network. Tunnels are listed and archived on the MCP tunnels page of the Claude Console:

```
platform.claude.com/workspaces/default/resources/mcp-tunnels
```

The runbook needs a few more lines after the address. Tunnels are workspace-scoped, so the operator picks the workspace holding the tunnel in the sidebar workspace picker, then opens the tunnel's row menu and selects **Archive**. The runbook should also warn that only the organization's admin role can do this, and that archiving stops connections immediately and permanently.